**Changing a teammate's role or offboarding them programmatically**

When someone in an Anthropic organization moves to a different job, their role can be reassigned through the Claude Admin API. In the Python SDK (releases since August 26, 2026), making a member a developer looks like this:

```python
client.beta.organization.users.update("user_...", role="developer")
```

When the person leaves, a second call takes them out of the organization:

```python
client.beta.organization.users.remove("user_...")
```

Replace `"user_..."` with the member's ID. Role changes go through `users.update`, and the removal method is named `users.remove`.